# Questions and answers: exposing an agent over MCP today

**My team exposes an agent as an ordinary Model Context Protocol (MCP) tool. Is that unusual?**
It is typical. The charter of the MCP Agents Interest Group (Agents IG) observes that agent-backed systems are usually exposed either as ordinary tools or through framework-specific integrations.

**What does that approach leave unstandardized?**
Four areas fall to ad hoc conventions: durable execution, capability discovery, delegation, and multi-turn interaction.

**Will an Agents Extension address them?**
That is undecided. The Agents IG plans to publish an evaluation of whether an Agents Extension is needed to complement Tasks, with documented use cases and relevant prototype evidence behind it. After that evaluation, the group may recommend an Agents Extension, recommend evolving Tasks, or document how existing MCP primitives are sufficient.

**When is the evaluation due?**
No target date is listed. The topic "Agents Extension evaluation and recommendation" is marked In Progress, and its champion is TBD. The charter's other discussion topic, a two-level agent definition proof of concept, is also In Progress without a target date. Its champions are the GitHub users @LucaButBoring and @madhaviai.

**Our use case raises an authorization question as well. How does the Agents IG treat that?**
Authorization is one of the cross-cutting concerns on which the group coordinates with other relevant groups. The full list is tasks, transport, events, skills, authorization, metadata, and external interoperability, and the coordination happens when an agent use case under evaluation raises such a question.

**Will the group's conclusions be written down?**
Documentation is in scope. The Agents IG documents agent-backed MCP use cases, its findings, and any recommendations that it produces.